New hires keep stopping by a data management lead's desk to ask how to do things in Medidata's products. She answers from memory, then digs up the department's own policy document to explain how their team does it.

The Platform Help service of the Medidata connector in Claude can take on those questions. It gives Claude access to Medidata's Knowledge Hub, which holds documentation and FAQs on how to use the various products in the Medidata platform. All Medidata platform users can access this service, unlike Site Ranking, which requires an Intelligent Trials/Study Feasibility subscription. After connecting Medidata under Settings > Connectors in Claude, each new hire can ask platform questions directly and integrate the answers with the team's own internal documents and policies.